Instant compaction is a pattern from the Claude Cookbook recipe "Session memory compaction" (published January 16, 2026), written in Python with the Anthropic SDK for the Claude API. It produces the session memory, a summary of the conversation so far, proactively in the background. The work begins once the conversation reaches a soft token threshold, a level set below the hard limit where compaction is required. A reactive approach would wait until the context is full before summarizing, but instant compaction does not.